Lena, a backend developer, hears that her company will start collecting Claude Code usage statistics. She wonders whether the files she edits will show up on a company dashboard.

By default they don't appear in metrics or events. Claude Code's OpenTelemetry export to an organization's backend is opt-in and needs explicit configuration, and its metrics and events leave out raw file contents and code snippets unless someone changes the settings. Events can include them once a variable such as `OTEL_LOG_TOOL_DETAILS` or `OTEL_LOG_RAW_API_BODIES` is set, so Lena asks her administrator whether either is on.

Trace spans travel a separate data path, where `OTEL_LOG_TOOL_CONTENT=1` adds tool content, so she asks about that variable too. All of this export is distinct from Anthropic's own operational telemetry.